Guardrails on a chatbot's input and output remain worthwhile even though Anthropic describes Claude as inherently resilient to misuse, out-of-scope queries and inappropriate responses. They are additional steps that strengthen the deployed chatbot against those three risks. Preventing such risks matters whenever you deploy a chatbot, and especially so in customer service scenarios.